The bucket for Transcripts (readable prompt and response copies) and Safety Correspondence (Safety Cases, Safety Notices, and your Safety Case Responses) has its own failure behavior in the Enterprise Frontier Safeguards beta. As long as Anthropic can't write to it, you don't receive Transcripts or Safety Cases there. On two platforms, Claude Platform and Claude Platform on AWS, a failure of this storage alone leaves requests unblocked.